Tomás copied an install command for Claude Code from a teammate's notes, `--ignore-scripts` flag included. On his Linux workstation, `claude` now answers with `Error: claude native binary not installed.`

That flag, like some pnpm configurations, skips the postinstall step of the `@anthropic-ai/claude-code` npm package, the script that swaps the placeholder `claude` for the real executable. The platform package holding that executable is still downloaded, so only the swap is missing. Tomás can reinstall without the flag or run the script himself, asking first if his organization restricts install scripts.

For a local install, he runs this in the folder he installed to:

```bash
node node_modules/@anthropic-ai/claude-code/install.cjs
```

For a global install, the path comes from npm:

```bash
node "$(npm root -g)/@anthropic-ai/claude-code/install.cjs"
```